`claude -p` sends a one-shot prompt, which makes it a quick test of Claude Code against an LLM gateway once the gateway address and a credential are set in the shell:

```bash
claude -p "Reply with one word: connected"
```

The test passes on two signs. The prompt returns a response, and the gateway's log records a `POST` to the `/v1/messages` path with status `200`. Claude Code adds a query string such as `?beta=true` to the request, so search the log by path and not by the full URL.